**Decision guide: is Claude Sonnet 5.6 the right model for a screenshot-description service?**

Suppose a product sends screenshots to Claude and needs written descriptions back. Claude Platform's "Choosing the right model" guide (https://platform.claude.com/docs/en/about-claude/models/choosing-a-model) treats this kind of choice as a balance of capabilities, speed, and cost. Take the three in turn.

*Capabilities.* Claude Sonnet 5.6 (`claude-sonnet-5-6`) accepts text and images and produces text, and visual understanding is one of its typical uses. If the service should confirm a model's limits and capabilities in code at startup, use the Models API. The reference for its list endpoint is https://platform.claude.com/docs/en/api/models/list.

*Speed and cost.* Latency ratings are relative to the current lineup, and real latency varies with prompt length, output length, and thinking effort.

| Model | Input / output per MTok | Latency |
| :-- | :-- | :-- |
| Claude Fable 5.2 | $8 / $40 | Moderate |
| Claude Opus 5.6 | $4 / $20 | Moderate |
| Claude Sonnet 5.6 | $2 / $10 | Fast |
| Claude Haiku 5.5 | From $0.10 / $0.50 | Fastest |

Claude Sonnet 5.6 is rated faster than Claude Opus 5.6 at half the base price. Claude Haiku 5.5 carries the fastest rating and the lowest starting price of the four.

*A question outside those three factors.* Someone approving the choice may ask how Anthropic evaluated the model's safety. The answer for Claude Sonnet 5.6 is in its system card, which holds the safety evaluations and deployment decisions: https://www.anthropic.com/document/claude-opus-5-6-sonnet-5-6-system-card.